A CloudTrail rule that hides events on a single value could also hide calls that Anthropic never made. This matters when filtering out the expected access-denied errors from checks on a customer-managed encryption key (CMEK) on Claude Platform or Claude Enterprise. The rule needs `userIdentity.accountId` equal to `915198916910` and `resources.ARN` equal to `arn:aws:kms:<REGION>:<AWS_ACCOUNT_ID>:key/<KEY_ID>`, together with `Y21lay12YWxpZGF0aW9u`. That last value is one any caller can set, and it belongs to the field `requestParameters.encryptionContext.associatedData`.